**Q: HTTP from a Claude Code mod: streaming responses, binary uploads, longer timeouts, redirects. What's supported?**

Claude Code 2.1.333 (November 30, 2026) added these for mods:

- `$.http.stream` reads a response body as it arrives.
- `$.http.fetch` accepts `{ base64 }` request bodies.
- `$.http.fetch` accepts `timeoutMs`, up to ten minutes.
- `$.http.fetch` accepts `redirect: "manual"`.

The streaming read is a separate call, while the other three additions belong to `$.http.fetch`. A mod that wants to process a long response piece by piece would use `$.http.stream`. A mod that calls a slow endpoint can raise `timeoutMs` on `$.http.fetch`, keeping in mind that ten minutes is the ceiling.